The Cowork version of the Claude in Chrome side panel supports the user's skills, plugins, and connectors, which behave the same way they do in Claude Cowork on desktop. A skill saved in the side panel can be run from any surface. Recorded workflows are an exception, as they are available in the classic side panel only. The panel runs as a Cowork session on Max, Ultra, and Team plans, on Pro as the rollout reaches the user, and on Enterprise where an admin has enabled it.